**Interview practice: choosing Claude Platform tools for an online plant nursery**

*Prompt:* Customers ask whether a fig tree is in stock, whether frost is expected tonight, and to be emailed a care sheet. Staff want an agent that tidies product files. How would you build this on the Claude API?

*A strong answer first explains why tools are needed.* Stock levels live in the nursery's database, and tonight's weather is newer than any training data. Claude has to fetch both through a tool, meaning an operation it can request, and the same holds for current prices. The email and the file edits are side effects. Claude can describe sending a message or writing a file, but a tool has to carry out the action.

*It then assigns an approach to each job.*

| Job | Approach | Reason |
| --- | --- | --- |
| Stock check, care-sheet email | User-defined client tools | Proprietary data, internal APIs, custom business logic |
| Product file cleanup | Anthropic-schema client tools (`text_editor`, `bash`) | Standard dev operations, a group that also covers desktop and browser control |
| Frost outlook | Server-executed tool (`web_search`) | Web search, web fetch and the code sandbox belong here |

*It finishes with ownership.* For the stock and email tools, the developer executes each call and also runs the agentic loop, returning `tool_result` blocks for as long as `stop_reason` is `"tool_use"`. The file tools run in the nursery's application too. For the frost search, Anthropic handles execution, and the developer reads the results instead of producing them.